**Turn off Security Center** is an action on the Security posture page in claude.ai, a page headed Security Center. It sits in the actions menu at the end of the page's header row. The effect reaches past the page: once it is off, the Compliance API's Security posture endpoint returns 404 for the organization, and it keeps doing so until the page is turned on again.